**`late_results = take_finished(MAX_IDLE_SECONDS)`: the path for responses without tool calls**

This line sits in the branch that Anthropic's Python loop for Claude async tools takes when a Messages API response has no `tool_use` blocks:

```python
if not calls:
    add_response(response.content)
    late_results = take_finished(MAX_IDLE_SECONDS)
    if not late_results:
        return
    add_results(late_results)
    continue
```

`take_finished` waits up to the given number of seconds, 1800 here, for a background call to finish and returns the final results that are ready. The response is stored first. An empty list ends the loop. A list with results is stored, and `continue` leads to the next request.